Session Notes, a Claude marketplace plugin that gives each Claude Code session a private notepad, stores its notes locally. According to its listing, the notepad for a session is saved as a plain file on the user's own computer. The listing also states that the notes are never sent to Claude, so what the user writes there is not passed to the model.